**Why Claude Code shows only 256 colors in tmux**

Inside tmux, which Claude Code detects through `$TMUX` being set, output is limited to 256 colors by default. The reason is that an unconfigured tmux does not pass through truecolor escape sequences. Lifting the limit takes two steps in order: put `set -ga terminal-overrides ',*:Tc'` in `~/.tmux.conf`, and afterwards set `CLAUDE_CODE_TMUX_TRUECOLOR` to a non-empty value such as `1` to permit 24-bit color.

```bash
export CLAUDE_CODE_TMUX_TRUECOLOR="1"
claude
```

Going back to 256 colors means unsetting the variable. Changing it to `0` or `false` leaves truecolor allowed, unlike the way most on/off variables behave.